A member of a Team or Enterprise organization may find that Claude's memory settings don't match instructions written for the current version. The likely reason is that a small number of such organizations still use the legacy memory experience. The improved version of memory from chats, known as the new memory experience, is otherwise offered across every Claude plan, namely Free, Pro, Max, Ultra, Team, and Enterprise.